To test a monthly invoice-summary agent, a developer at an accounting software firm keeps editing the schedule to fire a few minutes from now, then editing it back. The job is also paused until launch, so the developer has to unpause it for every trial.

A scheduled deployment in Claude Managed Agents (beta), which runs an agent on a cron schedule, can be fired by hand:

```
POST /v1/deployments/{deployment_id}/run
anthropic-beta: managed-agents-2026-04-01
```

RunDeployment triggers a manual run immediately, marked with `trigger_context.type: "manual"`. It works while the deployment is paused, so the monthly schedule can stay untouched and suppressed during testing. The Python and TypeScript SDK method is `client.beta.deployments.run`. Like a scheduled trigger, the manual attempt writes a `deployment_run` record holding either the created `session_id` or an `error.type`.